**Rechecking for open runs after the last one closes**

An agent reviewing hundreds of documents may finish one dynamic workflow run, read the server's ending notice, and decide in that same turn to start a second run. A Claude Managed Agents (beta) client that quit when the first run closed would miss this, so it looks again for open runs after the agent's turn. The turn is skipped only when archiving or termination of the session ended the run; no notice is sent then, and `session.status_terminated` arrives. The event that prompts the recheck is `workflow_run.status_ended`.